# `anthropic.tool_use web_search` inside a server span

`anthropic.tool_use web_search` is the OpenTelemetry span for a web search that the Claude API runs during a Messages API request. In a tool runner trace it can sit between two `anthropic.model_request` spans, all under one `anthropic.messages.create` server span. A custom tool such as `get_weather` is handled differently. The model's request to use it ends the API request, the tool runner (the Anthropic SDK helper that runs your tools) executes it, and a new request carries the result.